**Q: Hi! One of my teammates says she asked to publish her skill to everyone at our company on Claude, and that it's waiting on me as Owner. Where would that show up?**

Look under **Requests** in **Organization settings**, at https://claude.ai/admin-settings/skills?tab=requests. It's a tab if your organization has a **Plugins & skills** page, and a separate page if it has a **Library** group. **Requests** lists the plugins and skills that members of your Claude Team or Enterprise organization have asked to publish to the organization, and it's where you approve or deny each one. Your teammate's skill should be in that list, ready for your decision.